A lawyer has left a company's legal department to join a small firm, and she notices that the contracts plugin never asked her old team to pick a client before working. That is the default in the commercial-legal plugin of Anthropic's claude-for-legal repository: matter workspaces, which keep each client's or engagement's context apart, are off unless turned on. In-house users run at practice level only and never see them. There are two ways they get enabled. They turn on at cold-start, the plugin's first-run interview that builds the practice profile, for users in private practice. They can also be turned on by editing the `## Matter workspaces` section in the practice-level CLAUDE.md. Now that she serves several clients, either route applies to her.